Two practices improve on-brand content drafts in Claude Cowork. "Add an example to match" means dropping a piece you like into the working folder, where the brief and guidelines live, so Claude matches its structure and voice. "Ask for options" means adding "draft three versions with different angles" to the prompt and then picking the version that works best.